**Q: Claude approved my PR, I pushed a tiny fix, and its approval disappeared. Bug?**

No, that is the normal behavior of Claude Approvals. When Approvals evaluates a new push, it normally asks GitHub to dismiss Claude's own approval. Claude then approves the new commit only if the **Claude Approvals** check, which reports what the rules in `.claude/approvals.yml` decide, passes again.

Approvals from people are handled differently after a push. An earlier human approval that GitHub hasn't dismissed can still count when the diff's text matches the approved version, and it can stop counting when the text differs.